`claude_organization_settings_updated` is the entry to look for in the Compliance API's Activity Feed when auditing the API key exception of a Claude Console organization. A change to the setting **Allow API keys to perform sensitive actions** appears there as an `api_key_sensitive_actions_enabled` update. That setting, found on the Console's Security page, decides whether API keys can perform sensitive Admin API actions, the requests that can change who has access, weaken protections, or move the organization's data.